**What happens if the code Claude writes loops forever or simply takes too long?**

The call ends with an error. In the code execution tool, a tool call that runs past the maximum execution time returns a result whose `error_code` is `execution_time_exceeded`.

A second limit applies if you use programmatic tool calling, where tools are called from within the sandbox. In that case each REPL cell, meaning each piece of code run in the interactive Python interpreter, also has a 90-second wall-clock limit. The 90 seconds is measured per cell. Programmatic tool calling arrived with the `code_execution_20260120` tool version and isn't available on Claude Haiku 4.5.